**Which EKS token appears automatically, and which must be declared?**

Of the two tokens in an EKS pod that uses the projected-token path to the Claude API, one has to be declared. The Pod spec must project the token whose audience is `https://api.anthropic.com`, which Workload Identity Federation exchanges. The AWS-audience token arrives with no such entry. Annotating ServiceAccount `inference-worker` in namespace `inference` with `eks.amazonaws.com/role-arn: arn:aws:iam::123456789012:role/inference-worker` produces it, because that annotation is detected by the EKS pod identity webhook.